Lucía runs the front end for a volunteer group's online meetings and wants a tile to appear when someone arrives, disappear when they go, and a log of connection changes. The complete Zoom Video SDK for Web example in the Zoom plugin's video-sdk skill covers this with three listeners, alongside `peer-video-state-change`, which handles video starting and stopping.

```javascript
client.on('user-added', (payload) => {
  // Create UI container for new user
});

client.on('user-removed', (payload) => {
  stream.detachVideo(payload[0].userId);
});

client.on('connection-change', (payload) => {
  console.log('Connection state:', payload.state);
});
```

`user-added` fires for a new participant, and the example uses it to create that person's UI container. `user-removed` is where cleanup happens; its payload is an array, so the example reads `payload[0].userId`. `connection-change` exposes the current state as `payload.state`.